**I moved an agent from the `coordinator` type to `multiagent_20261001` and sent only a couple of settings. The rest came back as defaults. Is that a bug?**

That is the expected behavior in Claude Managed Agents (beta). An update to an agent's `multiagent` block, the field that configures delegation to other agents, merges only when the stored block and the update both use `multiagent_20261001`. If `coordinator` appears on either side, stored or sent, the update replaces the whole block, and every setting it omits takes its default.

Your stored block was `coordinator`, so the replacement rule applied. The same happens for a `coordinator` to `coordinator` update, or a move in the other direction. In those cases, send every setting you want the agent to have.